**Is "Owner access" one of the Security posture permission levels?**

*Editing a custom role in claude.ai. Expected three choices for Security posture: Can view, Can manage, Owner access. Where's the third?*

**Owner access** isn't a setting in that row. On a custom role's **Admin permissions** tab, **Owner access** is a row of its own. **Security posture** is a separate row on the same tab, and **Can view** and **Can manage** are settings within it.

Not every organization has the **Security posture** row: it is not available in organizations on a HIPAA-ready Enterprise plan. When custom roles lack that row, access to the Security posture page comes only from **Owner**, **Primary owner**, or a custom role with **Owner access**.